**Q: Bootstrap server is down, and devices are stuck waiting for its connection. I fixed the inference keys in the MDM profile. Still stuck. What's missing?**

You also need to set `bootstrapEnabled` to `false`. On a Claude Desktop device that waits for the bootstrap server's connection (20.24353.0 or later), correcting the connection in the profile doesn't restore service by itself.

With `bootstrapEnabled` set to `false`, the app uses the settings in the profile. Your server's settings, including restrictions and OpenTelemetry export, apply only if you copy them in. Deploy all of the profile changes together.

Keep retention periods out of the profile, because they can delete idle sessions unrecoverably. Organizations that use the Enterprise Admin Console under HIPAA should wait for the outage to end instead.